`client.files.upload()` on an `AsyncAnthropic` client matches the synchronous version in the Anthropic Python SDK: the interface is exactly the same, so `file` may be a `PathLike` object, a `(filename, content, content_type)` tuple or a `BinaryIO` object. Given a `PathLike` instance such as a `pathlib.Path`, the async client automatically reads the file's contents asynchronously.

```python
import asyncio
from pathlib import Path
from anthropic import AsyncAnthropic

client = AsyncAnthropic()


async def main() -> None:
    await client.files.upload(file=Path("/path/to/file"))


asyncio.run(main())
```